At a drive-through ordering system, a slow answer is as bad as none, so the developer wants the backup model to reply quickly or not at all, and a staff member takes over if it can't.

With server-side fallback in the Claude API, which retries a refused request on another model, that is what `"speed": "fast"` on a fallback entry does: the attempt runs in fast mode only and never drops to standard speed. Two outcomes need handling:

- If the entry's model has no fast mode, the whole request returns a 400 error, so confirm support before listing the model.
- If your fast mode limit on that model is 0 or already reached, you get the previous refusal back. This is the cue to hand the order to staff.

Leaving `speed` unset would allow a standard-speed answer.